**My client's portfolio had a rough quarter. I figure the prep doc leads with the good news and tucks that further down?**

It does the opposite. The `/pre-meeting` skill in Anthropic's Claude for Financial Advisors plugin tells Claude to put portfolio underperformance first in the prep document. The rule is worded "Underperformance goes first, not buried." The skill's goal is a client review document that an advisor can read in 10 minutes before walking into the meeting, and a weak result is placed where the advisor meets it early. The figures involved have to be real ones, since the same skill tells Claude never to fabricate performance numbers.